Priya runs the network for a logistics company that is about to put Claude Desktop on 400 laptops, pointed at the company's own inference provider. Her plan was to pilot it, watch the firewall logs for blocked connections, and open hosts one ticket at a time.

Claude Desktop can give her the list up front. The hosts it needs on third-party inference depend on the configuration that the administrator built, so the list comes from the window where that configuration lives. With Developer Mode enabled (**Help → Troubleshooting → Enable Developer Mode**), she opens **Developer → Configure Third-Party Inference…**, goes to **Egress**, and exports the allowlist. She opens those hosts on the perimeter firewall before rolling out to devices. The exported list can leave out some hosts, so she also opens the ones needed by the features that the company turns on.